# Worked example: choosing classic scopes for a Zoom Events organizer tool

Suppose a developer is building a tool for Zoom Events that does five things: creates events, generates access links, adds co-editors, checks whether event emails were sent, and displays sponsor tiers. The classic OAuth scopes reference in the partner-built Zoom plugin (anthropics/knowledge-work-plugins), which follows Zoom's developer docs, maps each permission scope to its APIs. The developer works through it feature by feature.

1. **Creating events.** Create an event falls under `zoom_events_basic:write`, along with Update an event, Delete an event and Event actions. Showing existing events uses List events and Get an event, which belong to `zoom_events_basic:read`.
2. **Access links.** `zoom_events_access_links:write` has Create event access link, Update event access and Delete event access link. Retrieving links uses Get event access link and List event access links from `zoom_events_access_links:read`.
3. **Co-editors.** Add or remove event co-editors sits under the singular `zoom_events_coeditor:write`. List coeditors sits under the plural `zoom_events_coeditors:read`.
4. **Emails.** `zoom_events_email:read` provides List event emails sent status and List event email types.
5. **Sponsor tiers.** List sponsor tiers is part of `zoom_events_exhibitors:read`, together with Get an exhibitor and List exhibitors.

The resulting set is:

```
zoom_events_basic:read
zoom_events_basic:write
zoom_events_access_links:read
zoom_events_access_links:write
zoom_events_coeditor:write
zoom_events_coeditors:read
zoom_events_email:read
zoom_events_exhibitors:read
```

Each of these also exists with `:admin` appended and the same APIs. The descriptions can differ: `zoom_events_basic:read` is "View your Zoom events", whereas `zoom_events_basic:read:admin` is "View all events information".